Samir raises the effort level in his main Claude Code session before a difficult debugging job, then spawns helpers in separate tmux panes. His install is old, and he isn't sure the helpers picked up the change.

The answer depends on the model and the version. In Claude Code agent teams, an experimental feature enabled with `CLAUDE_CODE_EXPERIMENTAL_AGENT_TEAMS=1`, his main session is the lead and the helpers are teammates. By default, a teammate running on the lead's model inherits the lead's effort level.

In split-pane mode, where each teammate has its own pane, this inheritance applies from v2.1.186. Earlier versions did not pass the lead's session effort to split-pane teammates. Samir therefore needs Claude Code v2.1.186 or later for his panes. The rule covers teammates on the lead's model, so he keeps his helpers on that model.